**Prominence, wording and workflow: three fixes for a skipped Skill rule**

Rule prominence, language strength and workflow structure are three things to adjust when Claude overlooks a rule that an Agent Skill already mentions, such as filtering out test accounts. The Skill can be reorganized so that the rule is more prominent. Its wording can be made stronger, with "MUST filter" replacing "always filter". The workflow section can be restructured. Claude A, the Claude instance that helps refine the Skill, might recommend any of these after seeing the current `SKILL.md` and a description of the miss.